# How to stop plugin updates on one SSH or WSL host in Claude Desktop on 3P

Use these steps when Code sessions of Claude Desktop on third-party (3P) run on a Linux or macOS SSH host, or in WSL, and the plugins on that one host should stop updating.

1. **Check the version.** Claude Code updates the plugins installed on such hosts, together with their hooks and without asking the user, in Claude Desktop 20.3155.0 or later. With the Enterprise Admin Console, this begins at 19.39161.0.

2. **Look for a restriction that already prevents the updates.** Claude Desktop doesn't turn them on for SSH hosts and WSL under restrictions such as `allowedWorkspaceFolders`, `blockReadsOutsideWorkingDirectories`, `allowedPluginMcpServers`, or `isLocalDevMcpEnabled` set to `false`.

3. **Look for a Claude Desktop key.** Setting `disableAutoUpdates` or `disableNonessentialTelemetry` to `true`, or `userPluginMarketplacesEnabled` to `false`, stops the updates on these hosts as well as in local Code sessions.

4. **Otherwise, edit the managed settings on the host.** Put `DISABLE_AUTOUPDATER` with the value `1` in the `env` block of Claude Code's managed settings there. The same variable in the device's managed settings leaves the host's updates running.

5. **Merge if the host had no managed settings before.** Add `parentSettingsBehavior` with the value `"merge"`. Without it, the host's first managed settings replace the policy that Claude Desktop supplies.

For a host that gets its first managed settings, the result looks like this:

```json
{
  "parentSettingsBehavior": "merge",
  "env": {
    "DISABLE_AUTOUPDATER": "1"
  }
}
```